A Swift developer who wants Claude inside an app for Apple platforms, working through Apple's Foundation Models framework, can plug Claude in as a server-side language model. The beta Swift package that provides this is named Claude for Foundation Models, and its repository lives at github.com/anthropics/ClaudeForFoundationModels.